**What Get Review Notice returns**

Get Review Notice, the beta Compliance endpoint `GET /v1/compliance/review/notices/{notice_id}` of the Claude API, answers a successful call with status 200 and a `BetaComplianceReviewNotice` object. That object is one message from Anthropic to an organization. The example response has eight fields: `id`, `case_ids`, `created_at`, `kind`, `message`, `organization_id`, `respond_by` and `type`.

```json
{
  "id": "id",
  "case_ids": [
    "string"
  ],
  "created_at": "2019-12-27T18:11:19.117Z",
  "kind": {
    "type": "response_requested"
  },
  "message": "message",
  "organization_id": "organization_id",
  "respond_by": "2019-12-27T18:11:19.117Z",
  "type": "compliance_review_notice"
}
```